Suppose a user asks a Claude application about the weather in Tokyo, and the application is designed so that Claude looks tools up on demand. Claude is meant to search for weather capabilities, get the matching definitions back in a tool result, and then call one of them. This search, receive and use sequence is the intended flow of the client-side pattern in the Claude Cookbook recipe "Tool search with embeddings" (November 24, 2025), where the application runs the semantic search itself and exposes it to Claude as a tool named `tool_search`.